An e-learning company has thirty agents on self-hosted Claude Managed Agents. A few of them grade student essays, and the rest are internal experiments such as a slide-renaming helper. The bill for automated session reviews is higher than the platform developer would like, and her first idea is to shut the experiments down.

A smaller step is available. Risk detection, the feature doing the reviews, lets an administrator select fewer agents to review, and this is one of its spend controls. Because each review is a billed call to Claude Haiku 5.5 through the server's inference provider, narrowing the set of reviewed agents is a direct way to limit those calls. She can ask an administrator to keep the essay graders selected and drop the experiments. Afterward, the **Risk detection** page shows administrators the cost of the last completed check.